A developer of an event-planning assistant wants it to check with a second model before drafting any conference schedule. She tried forcing the call through `tool_choice`, and after she switched the main model to `claude-opus-5-5` the request was rejected.

The consultation runs through the Claude API's advisor tool (beta `advisor-tool-2026-03-01`), in which the request's model, the executor, asks an advisor model for guidance. Eight executors reject forced `tool_choice`: `claude-fable-5-2`, `claude-mythos-5-2`, `claude-fable-5-1`, `claude-mythos-5-1`, `claude-opus-5-6`, `claude-sonnet-5-6`, `claude-opus-5-5` and `claude-sonnet-5-5`. On these models the advisor call cannot be forced, so it should be nudged from the prompt. In Python:

```python
response = client.beta.messages.create(
    model="claude-opus-5-5",
    max_tokens=4096,
    betas=["advisor-tool-2026-03-01"],
    tools=[{"type": "advisor_20260301", "name": "advisor", "model": "claude-fable-5-1"}],
    messages=[{"role": "user", "content": "Consult the advisor first, then draft the schedule."}],
)
```